**The Setting sources line in Claude Code's `/status`**

The `/status` command in Claude Code shows a **Setting sources** line, and that line is the first thing to read after `/sandbox` stops with `Sandbox settings can't be changed here`. The error means a Bash sandboxing key such as `sandbox.enabled` is set in managed settings or with the `--settings` flag. Run the command, read the line, and fix the source it lists:

```
/status
```

A listing of `Command line arguments` points to the `--settings` flag, while `Enterprise managed settings` points to keys that an admin needs to change.